**Do I need my own instrumentation to measure tool latency and error rates in an agent session?**

For inspecting a single Claude Managed Agents (beta) session, the Claude Console already reports those basics. Open the session viewer (Developers and Admins only), then the Tools tab of the Inspector side panel. It lists the tools that the session's agents are configured with, each with call counts, failures, and median duration. Note that the timing figure is a median.

From there you can drill down. Selecting a tool shows its individual calls, and you can jump to any one of them in the transcript, where the call's inputs and results are visible. If you want tool uses in your own observability platform, OpenTelemetry tracing is the feature for that.